A fitness-class booking app's developer remembers that Claude suggested a fix for double-booked slots during a Cowork session that ran in the cloud. He types "double-booked" into search on Claude Enterprise and gets no match. The session was titled "Wednesday cleanup."

His organization encrypts its data with a customer-managed encryption key (CMEK). In a CMEK organization, Cowork sessions in the cloud aren't indexed, so search matches only their titles. Cloud runs of scheduled tasks follow the same rule. Words that appear only inside the session can't produce a match.

Searching for "Wednesday cleanup" is the way to find this session, because those words are its title. Chats and project files behave differently: those added or updated after the key takes effect, which is up to a day after it is added, are indexed under the organization's key.